**Read-only volume mounts at a memory store's path**

A read-only volume mounted at a memory store's path does not protect the store in a Claude Managed Agents self-hosted sandbox (beta); it breaks the session's work item. The mount places a directory at that path, for example `/mnt/memory/user-preferences`. The worker, which creates each store's directory itself when it claims a session, fails the work item if anything is already there. To keep a read-only store's local files unchanged, disable `bash` and supply no custom tools or MCP servers that write to the sandbox's filesystem.